**Q: People keep saying my eval runner should "fail loud." What does that mean in code? It's a Python script testing a Claude-powered application.**

It means that when a case succeeded but a required field is missing, the runner raises an error and does not write that row. The check goes before the write:

```python
def require_fields(row):
    for field in ("cost_usd", "latency_s", "usage"):
        if row.get(field) is None:
            raise ValueError(f"missing required field: {field}")
```

Call this on each successful case before saving it. The alternative, substituting a default, puts values such as a `cost_usd` of `$0.00` into your results, where they look like data but almost never reflect a real measurement. Raising exposes the underlying fault, often a field-name mismatch or a silent lookup failure.